A student building a capstone project needs routes to add, fetch, change and remove patient records. She is unsure which HTTP method belongs to each action and what the server should send back.

The fhir-developer skill in Anthropic's Claude for Healthcare plugin lays out the FHIR RESTful endpoints, where `[ResourceType]` stands for a name such as Patient and `[id]` for one record's id:

```
POST   /[ResourceType]              # Create (returns 201 + Location header)
GET    /[ResourceType]/[id]         # Read
PUT    /[ResourceType]/[id]         # Update
DELETE /[ResourceType]/[id]         # Delete (returns 204)
```

Create is the only one of the four without an id in the path; it answers with 201 and a `Location` header such as `/Patient/{id}`. Read, update and delete all address a single resource by id, using GET, PUT and DELETE. A successful delete returns 204.